An agency keeps each client project in its own workspace on Claude Platform. When one project wraps up, the account lead asks a developer which keys belong to it, and the developer has been scanning the whole organization's list by eye.

A filter on the Claude API's List API Keys endpoint (`GET /v1/organizations/api_keys`, in beta) removes that chore. The optional `workspace_id` query parameter takes a Workspace ID and filters the listed API keys by it.

```bash
curl -G https://api.anthropic.com/v1/organizations/api_keys \
    -d 'workspace_id=wrkspc_01AbCdEfGhJkLmNpQrStUvWx' \
    -H 'anthropic-version: 2026-10-21' \
    -H "Authorization: Bearer $ANTHROPIC_API_KEY"
```

The developer substitutes the project's own Workspace ID. Results are still paginated at `20` per page by default, so a large workspace may need a higher `limit` or further requests.